**Counting events to work out where one sits**

A telescope-booking app keeps its own counter, adding one for each Access Transparency event it downloads, and hopes that number is the event's place in the organization's tamper-evident record. The counter is unnecessary.

The transparency log, a beta part of Access Transparency for eligible customers, is read through the Compliance API. An inclusion proof, which shows that an event is in the log, is requested by position alone:

```text
GET /v1/compliance/transparency_log/inclusion?leaf_index={index}
```

The endpoint cannot find an event by its activity ID. It does not need to, because the Activity Feed delivers the position on the event itself, in `transparency_log_leaf_index`. The developer should delete the counter, read that field from the fetched event, and send its value as `leaf_index`.